**Approving sixty file deletions one by one**

An office manager asks Claude in Cowork to clear outdated drafts from her team's Microsoft 365 files. She isn't using Auto mode, and she finds herself approving each deletion separately for most of an hour.

Claude for Government release 2026.12.16.1 added an **Allow for this task** option to approvals for the Microsoft 365 connector. It is available in Chat and Cowork outside Auto mode, on Claude Desktop 19.28495.0 or later. Choosing it on an approval lets Claude take the same kind of action, such as deleting files, for the rest of the task without asking again. She can pick it at the first deletion.

Some actions are excluded. Claude still asks each time before it sends email or Teams messages, or changes calendar events or automatic replies. If she then has Claude email the team about the cleanup, that message needs its own approval.